An operator named Sofia comes back from lunch to a running build and needs to learn which request the agent is working on, which run is active, and how deployment went.

In riv2025-long-horizon-coding-agent-demo, Anthropic's archived demo of an agent that builds apps from GitHub issues, the agent reads and writes that state through three parameters in AWS SSM Parameter Store:

```
/claude-code/current-issue
/claude-code/session-id
/claude-code/infra/deploy-state
```

The first holds the number of the issue currently being built. The second holds the active session ID, where a session is a single agent run. The third holds deployment status JSON from the CDK workflow, `deploy-infrastructure.yml`, with the fields `ApiUrl`, `FrontendBucketName`, `DistributionId` and `status`. The agent polls that last parameter to know when infrastructure is ready.